# Postmortem exercise: the follow-up question that returned a 400

This practice postmortem follows a Python service that calls `claude-opus-5-6` through the MCP connector, the beta Messages API feature for using tools on remote Model Context Protocol (MCP) servers.

**Symptom.** A user asked for a screenshot and received it. The next message, "What does the banner say?", failed with a 400 error.

**Cause.** The first turn sent `mcp-client-2026-11-21`. The follow-up path still sent `mcp-client-2025-11-20`, while its history held an `mcp_tool_result` block with an image inside. A request with such a block is rejected under any other `mcp-client` header. Had the older header been on the first turn, that turn would have succeeded without a picture, because the API always leaves images out without `mcp-client-2026-11-21` and puts a `text` block in their place.

**Fix.** Both turns now share one header value, and the assistant message goes back unchanged. Here `client`, `mcp_servers`, `messages` and `first` come from the opening turn:

```python
messages.append({"role": "assistant", "content": first.content})
messages.append({"role": "user", "content": "What does the banner say?"})

second = client.beta.messages.create(
    model="claude-opus-5-6",
    max_tokens=4096,
    betas=["mcp-client-2026-11-21"],
    mcp_servers=mcp_servers,
    tools=[{"type": "mcp_toolset", "mcp_server_name": "example-mcp"}],
    messages=messages,
)
```

**Further findings.**

- Replayed images count toward the image limits of the request that carries them, which matters as a conversation collects screenshots.
- The parser read the tool result from a fixed position. A response can open with `mcp_tool_listing` blocks, which record the tools a server returned, so the parser now finds `mcp_tool_result` by `type`.
- The parser also assumed that the second item in `content` was an image. It now confirms that `type` is `image`, since an omitted image arrives as text.